After three months of reviewing pull requests written by AI agents, a QA lead at an online retailer suspects that they need more fixes than his colleagues' own code. He wants to know whether anyone has seen this at scale, and what causes it.

CodeRabbit has. The claude.com page for the webinar "Plan First, Ship Faster: How CodeRabbit Built Agent Orchestration on Claude" reports what the company saw across millions of code reviews: AI-generated code produced 1.7x more issues than human-written code. The page also names a cause. Most of those issues traced back to misalignment, meaning a gap between what the developer meant and what the agent built. When the QA lead cites the 1.7x figure to his team, he should present it as CodeRabbit's observation from its code reviews. It points him toward checking how intent gets communicated to the agents.